**`org_domain_removed`**

`org_domain_removed` names the Claude Compliance API activity that records the removal of an organization domain. In the response from `GET /v1/compliance/activities` it is an `OrgDomainRemoved` object. The `domain` field, an optional string that may be null, contains the email domain that was removed from the organization. This excerpt leaves out `actor` and the remaining fields:

```json
{
  "type": "org_domain_removed",
  "domain": "example.com"
}
```